**Work with GitHub (Claude Tag use case)**

"Work with GitHub" is a Claude Tag use case for engineering and for anyone with repository questions. Claude Tag is Claude in Slack, reached through `@Claude`. In this use case Claude answers questions about a repository in the thread, watches pull requests on the user's behalf, and turns postponed chores into draft PRs. It requires the GitHub connection, which an admin links for the channel.